**Q: How does Clay itself explain why sales teams need AI? I'm curious what problem they think they're solving.**

Matthew Quan, enterprise growth lead at Clay, framed it as a problem of manual data work in Anthropic's case study on the sales outreach platform. "We're automating the mundane," he said, and he put a number on the problem: "80% of Sales work today is manual, laborious, data work." The 80% figure is Quan's own statement. His proposed division of labor followed from it: "In the era of AI, humans can focus on truly human, creative work, and we can leave the data work in the hands of AI."